Tool changes sometimes reach Claude later than the very next request in Anthropic's Go SDK tool runner. The API will not accept such a change immediately after a paused turn, so the runner returns the paused message as it is, lets the turn resume, and delivers the changes one request afterwards. The same waiting applies to a run that opens by resuming a stopped turn. The paused message is the one marked `pause_turn`. Pending changes from the `inline-tools-2026-09-15` methods such as `AddTools` also travel with a history-summarizing compaction requested through `CompactBeforeNextTurn` (`compact-2026-09-04` beta), except when that compaction comes after the final message.